**Q: Do I need retry or exception handling around the turn where my conversation changes Claude models? The history I resend contains `thinking` blocks from earlier turns.**

The switch itself doesn't call for any. As of 2026-09-03, the Claude API answers with HTTP 200 when a conversation with replayed `thinking` blocks moves to a different model. That covers all three shapes of switch: an upgrade (Claude Opus 5 to Claude Fable 5.1, for example), a downgrade (Claude Fable 5.1 to Claude Opus 5), and a round trip that leaves a model and later returns to it. The result was the same with `prefix_mismatch_behavior` set to `"error"` and to `"drop_block"`. A 200 doesn't tell you whether the earlier reasoning was used, since that depends on the direction. The behavior is dated, so check Anthropic's Preserved thinking page for the current rule.